The multi-reference pattern guide in the QuickDesign skill, found in the anthropics/claude-plugins-community repository, closes with a checklist titled "Checklist before generating." Its first item asks, "What references did the user actually upload? (re-scan their messages)". Claude is meant to go back through the conversation and identify the reference images the user really provided before it runs an image or video generation through the QuickDesign CLI. The guide's broader rule is that every relevant uploaded photo of the same subject should be passed as a reference instead of being described in words.